**One attempt, no retries: what a telemetry destination test sends**

A telemetry destination test in the Claude API makes a single delivery attempt and never retries it, so a failure in the result describes that one try. The request to the destination carries the destination's registered headers. Anyone looking for the test on the receiving side should look for one span named `anthropic.test`, the span emitted by the Test a Telemetry Destination endpoint.